**Which Entra role do I need to register the app for Claude Desktop's Microsoft 365 connector? Must it be a Global Admin?**

Global Administrator works, but it is one of three options. For the Microsoft 365 connector in Claude for Government, the person needs one of these roles in your Microsoft Entra tenant:

- **Cloud Application Administrator**
- **Application Administrator**
- **Global Administrator**

That person does two jobs: registering the application and approving its Microsoft Graph permissions for the whole tenant. If you hold none of these roles, pass the registration steps to someone who does, together with the list of permissions you intend to select under **Access** on the Config page.